`session.updated` lists only the fields that a session update request changed in Claude Managed Agents (beta), and it is emitted when at least one field did change. The new values apply on the next turn. For spending, the event to read is `session.usage`: a snapshot of the session's cumulative usage totals and tracked list cost. It also carries the session's budget when there is one, and a budget's amount is in cents ("500" is $5).